# Is AI Fluency for Scientists the right course for you?

AI Fluency for Scientists (beta) is a Claude Academy course. These questions help you decide whether to take it.

**Do you work in the life sciences?** The course is meant for working scientists in that area, whether your work is bench, computational or clinical. You can start with no AI experience.

**How much time can you give it?** Plan on about 3 hours across 40 lessons. A single lesson runs 2 to 7 minutes, and most lessons are exercises that you carry out in Claude.

**Do you need a credential?** The course awards no completion badge.

**Do its skills match your needs?** It teaches three abilities:

- getting help with the analysis of sensitive data without sharing the data itself
- asking for answers you can check, with code, assumptions and sources laid out
- handing off an entire workflow and testing whether the result deserves your trust

**Does AI only help you while you sit at the keyboard?** The course addresses this limit directly. In a chat you steer each step, so the time savings last only as long as you are present. Its section on working agentically covers giving the AI a whole workflow and knowing whether the outcome is reliable.

**Do you want something usable at the end?** Learners build three things:

| What you build | What it does |
|---|---|
| A workspace | Claude already knows your research, so you stop explaining it |
| An agent | It finds the new papers in your field and reports weekly |
| A five-task benchmark | It shows whether a new model is better at your work |